**Is that email field a throwaway?**

Building a room-booking assistant for a coworking space, a developer reaches a field asking for an email address. Her habit with sign-ups is to use a disposable alias that she deletes once the confirmation arrives.

That habit doesn't suit the contact address requested when activating Claude Models on Google Cloud (Anthropic managed), because the address stays in use. It first receives the setup link for the new Anthropic organization. Anthropic then uses it for setup and service notices, so a deleted alias would miss them. It has one further, conditional role: if the organization enables HIPAA readiness, Anthropic records this address with the acceptance of the Business Associate Agreement (BAA).

A lasting mailbox that the coworking company reads fits better. The address is not a sign-in method for the organization; people enter through **Open Claude Console** in the Google Cloud console.